**Q: Our Claude agent ends each run with a confident summary like "migration complete, all fixed," and the eval judge rates those summaries highly. Can I trust that score?**

Not as evidence that the work was done. For an agent that changes an environment, the transcript is narration, and a judge reading it grades the narration. The answer is the state the environment ends up in. Run each task in a disposable workspace, then score what the agent left behind with code, for example whether tests pass and expected rows are present. Keep a rubric or a pairwise judge (one that compares two outputs) only for matters of taste that a programmatic check cannot see: readability, how minimal the diff is, and the quality of the PR description.